**What do I actually have to build to get word-by-word replies in my Claude customer support chatbot?**

That behavior is called streaming, and adding it takes four steps:

1. Call the Anthropic Streaming API so that Claude's response is streamed.
2. Prepare your front end to handle the chunks of text as they come in.
3. Show each chunk the moment it arrives, which simulates real-time typing.
4. Add a mechanism that saves the full response, so users can view it if they navigate away and return.

The first step covers the API side. The second and third are work in your interface, because it has to accept and display partial text. The fourth step keeps the completed answer available after the stream has finished.